**How do I switch on thinking for Claude Opus 4.8, and do I get any say in how often it kicks in?**

Thinking is off on Claude Opus 4.8 unless the Claude API request turns it on explicitly with this setting:

```text
thinking: {type: "adaptive"}
```

That enables adaptive thinking, and its triggering behavior is steerable, so you do have a say. The control is your prompt. If the model thinks more often than you'd like, add guidance about when thinking is worthwhile, for example reserving it for problems that require multistep reasoning. Measure how any such prompt change affects performance. Under-thinking on hard workloads at `medium` effort calls for a different first step, which is raising the effort level.